**The default AI impact assessment template in aia-generation**

The aia-generation skill belongs to the ai-governance-legal plugin in the GitHub repository anthropics/claude-for-legal. It produces an AI impact assessment (AIA), a documented decision about whether an AI system is okay to deploy. In Step 4, "Write the assessment", the skill tells Claude to follow the seed structure stored in `~/.claude/plugins/config/claude-for-legal/ai-governance-legal/CLAUDE.md`, which is the team's own format, learned from a seed impact assessment during the plugin's cold-start interview. The built-in template is a fallback that applies only when no seed structure was captured.

At the top of the default template sits a work-product header whose content depends on the user's role. Below the title comes a block of identifying fields:

```markdown
**Prepared by:** [name] | **Date:** [date] | **Status:** DRAFT / APPROVED
**System owner:** [name] | **AI governance reviewer:** [name]
**Governance tier:** [Standard / Elevated / High]
**Track:** [Fast track / Full assessment]
```

The executive summary follows and is held to two sentences, which say what the AI does and whether it is okay to deploy. An overall risk rating closes the summary, chosen from four levels: 🟢 Low, 🟡 Medium, 🟠 High and 🔴 Very high.

Nine numbered sections make up the body:

1. System description
2. Affected parties
3. Data inputs
4. Decision-making and oversight
5. Accuracy and bias
6. Regulatory classification
7. AI policy consistency
8. Risks and mitigations
9. Recommendation

The last element is an unnumbered notice headed "Cite check".